A security engineer reviewing a proposed chat analytics bot asks a basic question: when an intern mentions the bot, whose database permissions apply, the intern's or the bot's?

In Anthropic's analytics deployment, Claude Tag queries the data warehouse as a service account, not as the human who asked. Anthropic's data team considers this the right design, since it avoids every Slack user needing direct warehouse credentials. The consequence is that everyone who can mention the bot has the bot's data access. There is no per-user row-level security, so whatever the service account can read, anyone in the channel can ask about. For that reason the team recommends permissioning the service account deliberately and taking the task seriously, warning that it is "easy to get wrong and hard to undo."